**`left_click` and the other four click members**

`left_click` shares one input shape with `right_click`, `middle_click`, `double_click` and `triple_click` in the Claude API's browser use tool, `browser_toolset_20260801`. The required parameter is `target`, of type `Target`, meaning either a coordinate or a referenced page element. Two parameters are optional: `tab_id`, which defaults to the active tab, and `modifiers`, a key chord held down while the click happens, like `"shift"` or `"ctrl+shift"`. `double_click` and `triple_click` repeat the left button, and the triple version typically selects a line or paragraph. Your application's executor performs each click in the browser it runs.